**Shrink and `revoked.txt`**

Shrink is the step of the openshell-policy reference (anthropics/claude-quickstarts) that turns access an agent's sessions stopped using into a diff of `policy.yaml`. For each destination it removes, shrink writes a line to `revoked.txt`, the profile's list of withdrawn `host:port` destinations, within that same diff. One case is left out: if two rules reach the same destination and just one is removed, no line is written, and promote, the step that offers used grants for the starting policy, will suggest the removed rule again. Entries in `revoked.txt` are compared as text, so a wildcard host does not cover the hosts beneath it.